**I run assays at the bench all day and have barely touched a chatbot. Isn't AI Fluency for Scientists really for the bioinformatics people who already code?**

No. AI Fluency for Scientists, a beta course on Claude Academy, is meant for working scientists in the life sciences, and it names three groups: bench, computational and clinical. Bench scientists like you are therefore part of the intended audience, alongside computational colleagues and clinical researchers. The course also requires no AI experience, so having barely used a chatbot does not rule you out. You can begin without any background in AI tools.